**Q: How does the feature-dev plugin come up with different designs?**

Phase 4 (Architecture Design) of the `/feature-dev` workflow in Anthropic's Feature Development Plugin launches 2-3 `code-architect` agents, the plugin's specialized agents for architecture design. Each agent has a different focus:

- Minimal changes: the smallest change, with maximum reuse.
- Clean architecture: maintainability and elegant abstractions.
- Pragmatic balance: speed plus quality.

The goal of the phase is to design multiple implementation approaches. In the README's OAuth example, the minimal approach extends the existing AuthService with OAuth methods, the clean approach adds a new OAuthService with a dedicated interface, and the pragmatic approach introduces an OAuthProvider abstraction integrated into AuthService.